**Design note: moving Claude Code from full lockdown to the official marketplace**

*Context.* Our managed settings currently set `strictKnownMarketplaces` to an empty array, which blocks every plugin marketplace source, including Anthropic's official one. We now want the official marketplace and nothing else.

*Policy.* The allowlist in `managed-settings.json` becomes:

```json
{
  "strictKnownMarketplaces": [
    { "source": "github", "repo": "anthropics/claude-plugins-official" }
  ]
}
```

This key suits enforcement. It is valid only in managed settings, blocks additions outside the list, takes the highest precedence with no override, and is checked before network and filesystem operations.

*Risk.* With this entry, Claude Code preserves an existing registration of the official marketplace and registers it on a fresh machine at the first interactive terminal session. Machines that ran an interactive terminal session under the lockdown are not covered: Claude Code recorded the blocked attempt and will not retry after the policy changes. Registration also commonly misses machines that have run Claude Code only through the VS Code extension, and non-interactive environments that run before any interactive terminal session.

*Mitigation.* We add the official marketplace to `extraKnownMarketplaces` in the same `managed-settings.json`, so Claude Code registers it automatically. That key is a team-convenience setting that registers missing marketplaces, can go in any settings file and can be overridden by higher-precedence settings. From managed or user settings it takes effect immediately, whereas a repository's files apply it only after the workspace trust dialog.

*Manual alternative.* On an individual machine, run `claude plugin marketplace add anthropics/claude-plugins-official`.